**Checking a model for instruction, reminder and tool changes**

An agent that updates instructions, sends single-turn reminders and swaps tools, all without losing its Claude API prompt cache, needs just one compatibility check. Claude Haiku 5.5, Sonnet 5.5 and 5.6, Opus 4.8, 5, 5.5 and 5.6, Fable 5, 5.1 and 5.2, and Mythos 5, 5.1 and 5.2 handle all three. The features are the mid-conversation system message (no beta), the `clear_at: "next_user_message"` system message (beta `mid-conversation-system-clear-at-2026-08-21`), and `tool_addition` / `tool_removal` blocks (beta `inline-tools-2026-09-15` or `mid-conversation-tool-changes-2026-07-01`).